**When to use citations in the Claude API**

Citations is the Claude API feature that shows which parts of your documents support Claude's answer. It is particularly valuable in four situations:

- Users need to verify information for accuracy.
- You are working with authoritative documents that users should be able to reference.
- Transparency about information sources is critical for your application.
- Users might want to explore the broader context around specific facts.